**Q: My Claude API agent piles up old tool output that it no longer needs. I'd like to drop that specifically, without summarizing the whole history. Can I?**

Context editing is the feature for that. Server-side compaction (beta, for Claude 4.6 and later models and Claude Mythos Preview) summarizes earlier conversation and is the primary strategy for long conversations. Context editing covers more specialized needs, with two strategies:

- **Tool result clearing** removes old tool results in agentic workflows.
- **Thinking block clearing** manages thinking blocks from earlier turns.

Stale tool output is a case for tool result clearing. Thinking block clearing matters on models that keep previous thinking blocks, where those blocks remain in context unless you clear them.